**Knowing when you've read every page of session events**

One response may not hold all the events needed to reconstruct workflow runs, the executions of programs that an agent writes to run other agents, in Claude Managed Agents (beta). You've reached the last page when the continuation value is absent or `null`. Go signals that with `""`, Java with `Optional.empty()`, Ruby with `nil`, and Python and Rust with `None`. Until then, request again with `page` set to the previous response's `next_page` (Ruby: `next_page_`; Java and PHP: `nextPage`; C# and Go: `NextPage`).